**Q: A teammate told me an API key is the only way to authenticate to Claude on Microsoft Foundry from TypeScript. Is that right?**

No. The Anthropic SDK for Microsoft Foundry (`@anthropic-ai/foundry-sdk`) also supports Azure AD authentication, known as Microsoft Entra, which you can use instead of an API key for enhanced security. You enable it by passing an `azureADTokenProvider` to the `AnthropicFoundry` constructor:

```ts
import { AnthropicFoundry } from '@anthropic-ai/foundry-sdk';
import { getBearerTokenProvider, DefaultAzureCredential } from '@azure/identity';

const azureADTokenProvider = getBearerTokenProvider(
  new DefaultAzureCredential(),
  'https://ai.azure.com/.default',
);

const client = new AnthropicFoundry({
  azureADTokenProvider,
  resource: 'example-resource',
});
```

The token provider replaces the `apiKey` option, while `resource`, your Foundry resource name, is still passed.